For a Claude subscriber who already pays for Pro and wants to move to the Max plan, the path begins with logging in to the existing account. The option to look for is labeled "Upgrade to Max." After selecting it, the Pro user picks either the 5x or the 20x usage tier, and a final confirmation completes the move to Claude Max.